**Design note: shared code and shared tests in MCP Inspector V2**

*Context.* Inspector V2, the new inspector for the Model Context Protocol (MCP), has three implementations: a Web UI for the browser, a CLI for the command line and a TUI, meaning a terminal UI. The Inspector V2 Working Group builds them.

*Shared code.* Common MCP and protocol interfaces come from Inspector Core, a new architecture that serves all the front-ends. The group's aim for it is the greatest possible reuse of code across Web, CLI and TUI.

*Shared tests.* The comprehensive testing apparatus follows the same pattern. It consists of test harnesses, fixtures and integration tests that are shared across every Inspector surface, namely Core, Web, CLI and TUI.

*Why several maintainers are needed.* The work crosses UI, protocol tooling and test infrastructure. No single maintainer owns that whole range, so the project depends on cross-maintainer collaboration.

*How the work was divided.* The charter adopted on 2026-04-11 recorded the following owners and statuses:

- Cliff Hall and Ola Hungerford owned the Web Inspector UI, which was In Progress. It was described as "dumb" components in Mantine and TypeScript with real MCP/Core interfaces.
- Bob Dickinson owned the Inspector Core shared-code architecture, which was In Progress.
- Bob Dickinson also owned the CLI and TUI Inspectors, likewise In Progress.
- The Working Group's Leads owned the testing apparatus, which had the status Planning.